**Glossary of Go SDK identifiers for the Claude Message Batches API**

The Message Batches API handles Messages API requests asynchronously. These are the Go names a batch program uses, grouped by role.

**For submitting**

- `anthropic.MessageBatchNewParams`: the argument to `client.Messages.Batches.New`. It holds the `Requests` slice.
- `anthropic.MessageBatchNewParamsRequest`: one entry of that slice, pairing a `CustomID` with `Params`.
- `anthropic.MessageBatchNewParamsRequestParams`: the required type of `Params`, with fields such as `Model`, `MaxTokens` and `Messages`. It resembles `anthropic.MessageNewParams` in most fields but is a distinct type.

**For calls that take a batch ID**

- `anthropic.MessageBatchGetParams{}`: follows the ID in `Get`.
- `anthropic.MessageBatchResultsParams{}`: follows the ID in `ResultsStreaming`. Both structs must be passed even when empty.

**For iterating**

- `stream.Next()` and `stream.Current()`: advance through the results and return the present one. `ResultsStreaming` returns only this stream, with no accompanying `err`.
- `stream.Close()`: deferred right after the call.
- `stream.Err()`: reports a failure, checked after the loop.

**For outcomes**, obtained from `result.Result.AsAny()`

- `anthropic.MessageBatchSucceededResult`, `anthropic.MessageBatchErroredResult`, `anthropic.MessageBatchCanceledResult` and `anthropic.MessageBatchExpiredResult`: one type for each way a request can end.
- `anthropic.TextBlock`: a text block found in a succeeded result's `r.Message.Content`.

The reading-side names appear together here:

```go
stream := client.Messages.Batches.ResultsStreaming(ctx, batch.ID, anthropic.MessageBatchResultsParams{})
defer stream.Close()
for stream.Next() {
    result := stream.Current()
    if r, ok := result.Result.AsAny().(anthropic.MessageBatchSucceededResult); ok {
        for _, block := range r.Message.Content {
            if text, ok := block.AsAny().(anthropic.TextBlock); ok {
                fmt.Printf("[%s] %s\n", result.CustomID, text.Text)
            }
        }
    }
}
if err := stream.Err(); err != nil {
    log.Fatal(err)
}
```